Claude Haiku 5.5 answers the need for the lowest latency and price in the Claude model lineup. Four example use cases go with that position: real-time applications, high-volume intelligent processing, cost-sensitive deployments needing strong reasoning, and subagent tasks. For any of them, Claude Haiku 5.5 is the model to consider first, with testing on the actual use case showing whether it meets requirements.